**Backlog triage: sorting three Claude Platform tickets by urgency**

A product team reviewed three tickets in mid-June 2026 and ranked them by what would happen if each were ignored.

**Deadline: replace Claude Opus 4.1.** The team's backend still called `claude-opus-4-1-20250805`. Anthropic had announced that model's deprecation on June 5, 2026 and scheduled its retirement on the Claude API for August 5, 2026, two months later. The recommended destination was Claude Opus 4.8. This was the only ticket with a date attached, so it went first.

**Optimization: shorten advisor responses.** One workflow used the advisor tool, and the advisor model's replies ran longer than the workflow needed. Since June 2, 2026, the tool had accepted a `max_tokens` parameter, set as `tools[].max_tokens` on the advisor tool definition. It capped the advisor's output for each call, which reduced latency and output token cost. The team scheduled it second and limited it to workloads that did not need full-length advice.

**Experiment: try Claude inside the Apple app.** On June 9, 2026, Anthropic released a Swift package that added Claude as a server-side `LanguageModel` in Apple's Foundation Models framework. Code could reach Claude through `LanguageModelSession`, the same API used for Apple's on-device model, on iOS 27, macOS 27, visionOS 27 and watchOS 27 (beta). Because the package was itself in beta, the team opened a prototype branch and set no ship date.